**Server tools on a message thread restrict async results**

Server tools affect which async tool results a Claude Messages API message thread accepts. Expect a 404 error with the code `thread_not_found` in two situations. In the first, a running result or a late result follows a response that has an unfinished server tool call, MCP connector call, or run of Claude's code. In the second, the thread's `tools` includes a server tool and a late result follows a response that ended the turn. A running result reports a call in progress, and a late result arrives afterward.